**Q: My Claude Managed Agents session mixes models across agents, with a budget amount of "500". Is that $500, and which model's rates apply?**

The amount is in cents, so "500" is $5. In Claude Managed Agents (beta), a session budget is one cap that all of the session's threads share, where a thread is the place each agent works. Three agents under a "500" budget spend from the same $5.

No single model's rates apply to the whole session. Each thread's cost is priced at that thread's own served model, so threads served by different models are priced separately and counted against the common cap. As the cap is reached, the threads pause independently of one another.